**We're past auth and video on our Windows Zoom client. Does the Zoom plugin's Meeting SDK skill have sample code for in-meeting features like breakout rooms, chat or captions?**

All three have examples in the `zoom-meeting-sdk-windows` skill, which ships with the partner-built Zoom plugin in anthropics/knowledge-work-plugins. The guide `examples/breakout-rooms.md` describes the 5 breakout room roles and how to create, manage and join rooms. Sending and receiving messages is the subject of `examples/chat.md`, which also covers rich text, threading and file transfer. For live transcription and closed captions, including multi-language translation, the skill provides `examples/captions-transcription.md`. The skill describes its `examples/` folder as complete working code for the Zoom Windows Meeting SDK.